**Three mistaken assumptions about scheduled tasks and the Claude Compliance API**

Teams that build on the Compliance API's remote session endpoints, which return cloud sessions and their transcripts to Claude Enterprise organizations, can carry over expectations that do not hold for scheduled tasks. Coverage of some products on these endpoints is in beta.

**"We can fetch the task list first, then walk each task's runs."**
There is no task list to fetch. Scheduled tasks cannot be listed, retrieved, or deleted through any Compliance API endpoint. The starting point is the remote session list, which returns the cloud runs of Cowork scheduled tasks as sessions. An integration that needs to remove a task also has no call to make for it.

**"Claude Code scheduled runs never appear, so seeing one is a bug."**
The list leaves out most runs of Claude Code cloud scheduled tasks, but not all of them. When a run belongs to a project in the new projects experience, the remote session list can include it. Write the integration so that it accepts such a run, and do not rely on the list for complete coverage of Claude Code tasks.

**"Transcripts will still be there whenever we get around to pulling them."**
Remote session transcripts, such as those from Cowork in the cloud, have no default retention period, yet a scheduled task's sessions depend on the task continuing to exist. A user is free to delete it at any time, which deletes the sessions its runs started and puts them beyond recovery through the Compliance API. For transcripts that you must keep, run exports at regular intervals instead of waiting until someone asks for one.